**One Zod schema for both the request and the check**

Code that models its data in Zod can use a single schema twice when asking Claude for structured output. The schema becomes the JSON schema output format sent with the request, and Zod validates and parses what comes back. In the Anthropic TypeScript SDK the helper that does this is `zodOutputFormat(zodObject)`, and the parsed value is read from `message.parsed_output`.

```ts
import Anthropic from '@anthropic-ai/sdk';
import { zodOutputFormat } from '@anthropic-ai/sdk/helpers/zod';
import { z } from 'zod/v4';

const client = new Anthropic();
const message = await client.messages.parse({
  model: 'claude-sonnet-5-6',
  max_tokens: 1024,
  messages: [{ role: 'user', content: 'What are the first 3 prime numbers?' }],
  output_config: { format: zodOutputFormat(z.object({ primes: z.array(z.number()) })) },
});

console.log(message.parsed_output?.primes);
```